**Handing a Claude dashboard to Perplexity Computer**

Perplexity Computer appears in the Claude marketplace as a plugin, and its listing states the purpose in one line: "Hand off Claude dashboards to Perplexity Computer and keep building on them". The same name covers two things in this arrangement. One is the plugin that a user adds to Claude, and the other is the Perplexity Computer product that receives the work.

A handoff begins inside Claude. The user opens the Share menu, chooses Export, then Send to, and sends the dashboard to Perplexity Computer. On the receiving end, Computer rebuilds the dashboard in a new thread. That thread is the place in Perplexity where the user can continue the work.

Sending a dashboard away does not hide the result from Claude. According to the listing, the user can do three things from Claude once the thread exists:

1. Read the thread's status and its messages.
2. See the files that Computer produced.
3. Get download links for those files.

The listing therefore describes traffic in two directions. A dashboard travels from Claude to Perplexity and is rebuilt there. Information about the outcome, in the form of status, messages, files and download links, can then be retrieved from Claude.